**Q: Which headers can I set on a Claude API file delete call? Are any of them mandatory?**

Apart from authentication, Delete File (`DELETE /v1/files/{file_id}`, in the beta API reference for the Claude API's Files API) lists three headers, and all three are marked optional:

- `anthropic-version` takes a string, for example `2026-10-21`.
- `anthropic-beta` takes an array of `AnthropicBeta` values.
- `anthropic-workspace-id` takes a string.

This request sets only the first of them, alongside the `Authorization` header that carries the API key:

```bash
curl https://api.anthropic.com/v1/files/$FILE_ID \
    -X DELETE \
    -H 'anthropic-version: 2026-10-21' \
    -H "Authorization: Bearer $ANTHROPIC_API_KEY"
```